Nadia, a game developer, installed an add-on package for Claude Code months ago, and it brought several slash commands she never uses. She looked for their folders among her own skills and found nothing to delete.

Those are plugin skills, and Claude Code removes them through the plugin that provides them. Nadia can either disable the plugin or uninstall it. She can do that from the `/plugin` menu, or uninstall with a command of this form:

```
/plugin uninstall <plugin-name>@<marketplace-name>
```

For a plugin named `shader-tools` from a marketplace named `studio-market`, she would type `/plugin uninstall shader-tools@studio-market`.

Claude Code unloads the plugin's skills when the change applies or when she restarts. The action targets the plugin itself, so Nadia should check that she doesn't depend on any of its other skills first.